**What's the correct signal to execute a tool when streaming from Claude?**

*I currently fire the tool once its arguments look complete. A colleague says that's risky but couldn't explain why.*

Use the stop reason. An application reading a Messages API stream should run tool calls only when the stop reason is `tool_use`. That value arrives in a `message_delta` event near the end of the stream, as `delta.stop_reason`.

Block-level signals are not a dependable trigger. A `tool_use` block can stay open, meaning its `content_block_stop` event never comes, and no further block follows an open block. With a strict tool call, the input might also arrive all at once at the end of the call. So collect the `tool_use` blocks as they stream, wait for the stop reason, and skip execution if it is anything other than `tool_use`.